**Launch checklist for a first large workflow run**

Use this list before an agent on self-hosted Claude Managed Agents starts large dynamic workflow runs. Dynamic workflows are in beta and on by default: an agent writes a script that starts many agents and combines their results, and your server runs it in the background.

1. **Check your rollback position.** After the first run, even one that fails, releases that predate dynamic workflows can't start on your database. Returning to one means restoring a backup from before that run and losing later changes.

2. **Estimate concurrency.** With the default `scheduler.max_concurrent_turns`, a server runs at most 128 workflow agents at once. If you expect to be near that often, plan 4 vCPUs for every server, along with 8 GiB of memory (1 GiB more with the Files API).

3. **Apply the size for your platform.**
   * On Kubernetes, open the server values file and work under `server.resources`. CPU goes in as a request, `requests.cpu`. Memory goes in as a limit, `limits.memory`.
   * On Docker Compose, provide the CPU and memory by sizing the host.

4. **Have clients budget their sessions.** Each session whose agent has workflows should carry a session budget. A run can still spend several times a small budget, because each running agent finishes its current model request.

5. **Plan how to watch the run.** A client can track a run by following its states and events. An operator can list open runs on Kubernetes with this command, using the earlier object names instead if the values file sets `earlierNames: true`:

```bash
kubectl -n cma-server exec deployment/cma-server -- /usr/local/bin/cma-server sched -config /etc/cma-server/config.yaml runs
```